**Q: Since the thread remembers the conversation, can I drop `mcp_servers` and `container` after the first call? Also, my MCP token rotates. Will that break things?**

Keep sending both. A message thread (beta, Claude Messages API) stores the conversation for a short time, but the API doesn't save MCP server URLs, MCP tokens or the container `id`. Every thread request that uses `mcp_servers` or `container`, continue requests included, has to carry them again.

Token rotation is fine. `mcp_servers` is a fixed field, meaning its value has to match across the thread, yet each server's authorization token is exempt and can be new on any turn. Altering anything else in `mcp_servers`, or the `skills` in `container`, returns a 400 `thread_fingerprint_mismatch`.